A real-estate listing writer built on the Claude API has never had a systematic check on its output; the founder reads a few listings and trusts his gut. He now wants it faster and can't tell whether a change would make the listings worse.

What the project lacks is an eval, a test of output quality, and this subcommand builds one:

```
/claude-api build-eval
```

An eval is needed to confirm that a latency change kept quality, which is half of calling it a win. The other half is a measurement showing that the wait fell.

He can begin without one. `/claude-api latency-optimize` can profile the code, list options and propose diffs with no eval in place. It notes the absence once, offers `/claude-api build-eval` once, and on a yes carries on building the eval in the same session.